**Q: Beyond locking features, can I control how Claude Code's managed policy itself gets assembled, like combining sources or generating it dynamically?**

Three managed-only delivery keys handle that:

- `managedSourcesBehavior` decides whether Claude Code applies one managed source or composes every one of them.
- `parentSettingsBehavior` decides whether host-supplied parent settings merge under the managed policy.
- `policyHelper` is an executable that computes managed settings at startup.

For combining several managed sources, look at `managedSourcesBehavior`. For generating the policy with a program when Claude Code starts, look at `policyHelper`. All three are read only from a managed source, meaning settings your organization deploys, so placing them in user or project settings files has no effect.